**I'd like Claude to use `gh api` instead of `curl` behind our Agent Proxy. The Bearer credential for `api.github.com` is already saved. What else?**

Two more steps apply on runners without Anthropic-managed git. Install the GitHub CLI in the runner image, then give `GH_TOKEN` a placeholder value in the runner's environment:

```bash
GH_TOKEN=unused
```

The placeholder exists only because `gh` won't start without a token. A real token there wouldn't help, since the self-hosted Agent Proxy (public beta) removes a Claude Code session's `Authorization` header on requests to github.com and its subdomains, and access comes from the saved Bearer credential. The `gh pr` commands still fail because they call GraphQL.